During review of a sandboxed lab-notebook assistant, someone spots that the customer's token sits in a world-readable file that a script truncates and rewrites in place.

That token is a Linked billing OAuth access token (Claude Platform OAuth is in beta), and anyone who holds it can bill the customer until it expires. The sandbox layout for it has two permission settings: `0700` on the `credentials` directory and `0600` on the token file. Updates never edit the existing file. Code running as the agent's user writes a fresh `0600` file and renames it over the old one, so the agent can't read half a file. In Python, `tempfile.mkstemp` called on the `credentials` directory creates the `0600` file, and `os.replace` performs the rename.